Ingrid, a data analyst, has a Python function that draws a sales chart. She wants her agent to call it and receive the picture itself, not the text description that she currently types out as a substitute.

Custom tools in the Claude Agent SDK for Python fit. Version 0.0.22, released when the product was still called the Claude Code SDK, introduced custom tools implemented as in-process MCP servers. MCP is the Model Context Protocol, and in-process means that the server runs inside her own program. The same release introduced hooks, callbacks tied to events such as tool use. Returning a picture needs a later release: version 0.1.4 let SDK MCP server tool calls return image content blocks. Ingrid therefore uses 0.1.4 or later, exposes the function as a custom tool and returns the chart as an image content block.